An invoice-sorting app uses Claude behind a fixed button, and its users have no way to send open-ended prompts and get open-ended output. The developer holds the key and bucket for safety data and dreads vetting hundreds of small-business customers one by one.

Under Enterprise Frontier Safeguards (EFS), in beta for customer traffic, an offering that answers no to the open-ended test is non-promptable. On Claude Platform, a non-promptable offering with a company-held key and bucket has no customer eligibility check. The developer uses one user profile for the whole application. A user profile is an API record that lets Anthropic tell one customer's or application's requests apart from others, and each request carries its ID.

If the app runs on a cloud platform instead, Claude Platform on AWS included, the developer should ask the account team first.